**What exact math does the TRES balance validation skill use for the dollar figures, and does it change for DeFi position tokens?**

The tres-asset-balance-validation skill, in the TRES Finance plugin for Claude Code, takes `price` from the DeBank token and multiplies both amounts by it. The fiat delta is the absolute amount difference times that same price. Position tokens follow the same principle, using the aggregated TRES amount, which sums a position's entries for the same token.

```python
# For regular tokens:
price = debank_token['price']  # single source
tres_fiat = tres_amount * price
debank_fiat = debank_amount * price
delta_fiat = abs(tres_amount - debank_amount) * price

# For position tokens — same principle:
price = debank_asset_token['price']
tres_fiat = tres_aggregated_amount * price
debank_fiat = debank_amount * price
delta_fiat = abs(tres_aggregated_amount - debank_amount) * price
```